The `"disabled"` thinking type asks Claude to respond without thinking, and in the Claude API its acceptance varies by model. It is sent like this:

```json
{"thinking": {"type": "disabled"}}
```

Claude Opus 5.5 and Claude Sonnet 5.6 answer it with a 400 error whatever the effort level, the setting for how many tokens Claude spends. Claude Haiku 5.5 and Claude Opus 5 refuse it in two narrower cases: when effort is `xhigh` or `max`, and when a per-message `output_config` changes the effort level during the conversation.